**Q: Honestly, I'm tired of describing my project from scratch whenever I open a fresh chat. Does Jetpost do anything about that, and can I dig up older material later?**

Jetpost's listing in the Claude marketplace addresses both. The feature it calls shared AI memory keeps decisions, plans and research in one place that any AI assistant can read. The listing says the result is that "you stop re-explaining your project in every new chat." For older material, the plugin offers search over your knowledge base: you can find past notes, decisions and conversations across your workspace, the space in which Jetpost organizes a team's notes.